A podcast network summarizes episode transcripts in bulk with Java. After the team switches the job to the beta client and updates the request imports, the variables that hold the job and its answers still have the old types, and they no longer match what the calls return.

On the beta path of the Message Batches API, `client.beta().messages().batches()`, the Claude Java SDK names its result classes with a `Beta` prefix. Two declarations change:

- `MessageBatch`, the object that describes the batch, becomes `BetaMessageBatch`.
- `MessageBatchIndividualResponse`, the result of one request in the batch, becomes `BetaMessageBatchIndividualResponse`.

The params classes follow a different rule, which is easy to mix up with this one. `BatchCreateParams` and `BatchResultsParams` keep their names and are imported from `com.anthropic.models.beta.messages.batches`. Code that stays on `client.messages().batches()` continues to use the unprefixed result types.